**Limits on messages between Claude Code sessions**

Claude Code 2.1.323 raised two limits on messaging between a user's sessions. Each session on the same machine can now send the others 100,000 messages without a prompt from the user, up from about 20. A session in the Claude Desktop Code tab can likewise send 100,000 messages to the user's other sessions before it waits for the user to type again; its earlier limit was 20.